**From one message to a finished task**

A developer sends a single message asking an agent to write and run a script. On the service side, a sandbox is provisioned, an agent loop selects tools, those tools execute in the sandbox, updates stream back as the work proceeds, and the agent finally goes idle. This five-stage sequence is how Claude Managed Agents, a beta feature of Claude Platform, handles a user event. The trigger is the event that the application sends to a session (a running instance of an agent), and the last stage is signaled by a `session.status_idle` event.